**Log out**, in the Claude Desktop account menu, is one of two ways for a user to leave an organization that uses the Enterprise Admin Console. The other is to pick a different organization from the same menu. Either way, the user signs in to Claude again. Leaving restarts the app, as does every move into such an organization, and it also ends the user's in-app sign-in to the organization's inference provider.